**Q: My Slack channels are honestly a firehose, and I don't want a digest that's just as long. How is the Daily brief agent supposed to pick what goes in and keep it accurate?**

The instructions in `agents/daily-brief/agent.md`, part of the Daily brief quickstart for Claude Managed Agents, set one test for inclusion: an item earns a line only if you would act on it today. After choosing, the agent is told to verify every item against its live source just before posting. It then has to write the brief inside the length cap, a limit you set in your `preferences.md` file, and to include one line for gaps. The result is meant to be a single short brief in your destination channel.